`client.beta.environments.work.poller()` and `client.beta.environments.work.worker().handle_item()` make up the Python drain loop for a webhook-driven Claude Managed Agents self-hosted worker. The poller is an async iterator that yields claimed work items until the queue is empty. The loop body services each one in `/workspace`, passing the work ID, environment ID, session ID (`work.data.id`), environment key and per-session secret.

```python
async for work in client.beta.environments.work.poller(
    environment_id=environment_id,
    environment_key=environment_key,
    block_ms=None,
    reclaim_older_than_ms=2000,
    drain=True,
    auto_stop=False,
):
    await client.beta.environments.work.worker(workdir="/workspace").handle_item(
        work_id=work.id,
        environment_id=environment_id,
        session_id=work.data.id,
        environment_key=environment_key,
        work_secret=work.secret,
    )
```